**`name` and `description` in a Claude Code `plugin.json`**

The `name` field of a Claude Code plugin manifest is required and must not contain spaces. It identifies the plugin and serves as the prefix on every skill and agent the plugin provides. The `description` field supplies the text that users see for the plugin in `/plugin`.

```json
{
  "name": "my-first-plugin",
  "description": "A greeting plugin to learn the basics"
}
```

With this manifest, a skill called `hello` runs as `/my-first-plugin:hello`.